# Code review: a repository agent built on the TypeScript Agent SDK

The author wanted an agent that works across two folders and never uses the shell.

```typescript
import { query } from "@anthropic-ai/claude-agent-sdk";

for await (const message of query({
  prompt: "Summarize the build setup",
  options: {
    cwd: "/work/app",
    additionalDirectories: ["/work/shared"],
    allowedTools: [],
    env: { CLAUDE_AGENT_SDK_CLIENT_APP: "repo-helper" },
  },
})) {
  console.log(message);
}
```

**`allowedTools: []` doesn't remove Bash.** That option names tools to auto-approve (apart from calls that still need approval), and Claude remains able to call tools missing from it. Blocking belongs in `disallowedTools`. The bare name `"Bash"` removes the tool from Claude's context. If only deletion were the concern, the scoped rule `"Bash(rm *)"` would leave Bash available and deny matching calls, for the command as written, in all permission modes, including `bypassPermissions`.

**`env` drops inherited variables.** Setting `CLAUDE_AGENT_SDK_CLIENT_APP` correctly identifies the app in the User-Agent header, but `env` replaces the subprocess environment rather than merging with `process.env`, so `PATH` is lost. Spread `process.env` first. A settings file's `env` block can still override these values.

**`additionalDirectories` can bring more than file access.** While `cwd` (default `process.cwd()`) sets the working directory, each extra directory is passed to Claude Code as `--add-dir`. With the `project` setting source, Claude Code also loads the skills, commands and subagents in `/work/shared`.

Corrected options:

```typescript
const options = {
  cwd: "/work/app",
  additionalDirectories: ["/work/shared"],
  disallowedTools: ["Bash"],
  env: { ...process.env, CLAUDE_AGENT_SDK_CLIENT_APP: "repo-helper" },
};
```